To save finished recipes, the developer of a meal-planning app keeps a `String` beside Claude's live output and appends every fragment to it by hand. The app is written in Rust, and that homemade buffer holds only the text, with no record of token usage.

The Claude API Rust SDK can do the assembly itself. Calling `accumulate()` on the result of `create_stream(params)` makes the stream build the final message while it delivers events. The order matters, because `accumulate()` comes before `.await`:

```rust
let mut stream = client.messages().create_stream(params).accumulate().await?;
while let Some(event) = stream.try_next().await? {
    if let Some(text) = event.text_delta() {
        print!("{text}");
    }
}
let message = stream.final_message().await?;
```

Cooks still see the recipe appear live. Afterward, `final_message()` returns the complete message, including usage such as `message.usage.output_tokens`, and the hand-built buffer can be deleted.